**Do I have to generate an API key to link Cloverleaf with Claude? And what else do I need before I start?**

No API key is involved. The Cloverleaf integration for Claude connects through a secure browser sign-in using OAuth, so you authorize the link by signing in, and there are no API keys to manage. Cloverleaf says that connecting takes seconds. The prerequisite is a Cloverleaf account with completed assessments. Those assessments, such as DISC, 16 Types, Enneagram and Motivating Values, are what Cloverleaf turns into the coaching that you receive inside Claude.